**Declaring whose API a connector uses**

Anthropic asks each connector author whether personal health data or sponsored content passes through the MCP server being submitted to the Claude Connectors Directory. The author also states who is behind the underlying API, choosing among their own API, a partner's API proxied with permission, and a third-party API outside their control. Both declarations are made in the developer portal step titled Data handling.